**Newbie here! My Claude Managed Agents session has a file I need locally. I've got as far as listing files in Ruby, so what's the last step?**

Download by file ID, call `.read` on what comes back, and write the result to disk:

```ruby
files = client.beta.files.list(scope_id: session.id, betas: ["managed-agents-2026-04-01"])
content = client.beta.files.download(files.data[0].id)
File.binwrite("output.txt", content.read)
```

`client.beta.files.download` hands you a content object, and `.read` pulls the data out of it. `File.binwrite` is plain Ruby and saves that data under the name you choose. The last two lines collapse into one if you like: `File.binwrite("output.txt", client.beta.files.download(files.data[0].id).read)`. Index `0` picks the first listed file, so change it when the session has several and you want another.